A purchasing manager worries that an automated investigation might blame a long-time vendor and start shopping for a replacement before anyone in her company has agreed the vendor was at fault.

The supplier-caused flag contract in Anthropic's claude-for-manufacturing plugin takes the same concern seriously. It states that "a supplier-caused determination is a commercially significant claim", because it says a vendor caused a defect and it starts a search for an alternate source. Chain 5, the workflow from a supplier-caused escape to an alternate source, therefore gates on a human owner before the flag is acted on. The approval travels inside the payload, and the consuming skill, `supplier-quote-request`, does not get to assume it. The fields `approved_by` and `approved_at` are required to act, and `approval_state` takes `draft`, `approved` or `rejected`. Only an `approved` flag starts a sourcing action.